Incremental refactoring, in Anthropic's article "Optimize code performance quickly" (October 6, 2025), means replacing inefficient code with proven alternatives by optimizing database queries, implementing caching and refactoring algorithms. The article credits the approach with minimizing deployment risk. It also states the cost: coordination across multiple engineers and extensive testing. Large-scale optimizations, it adds, span repositories and demand an understanding of complex interactions between system components.